An engineer has refactored how the healthcare plugin's contracts engine checks quotations. He wants to know that honest citations still pass and that a made-up quote is still caught.

The contracts `verify` skill in anthropics/healthcare names a core chain of tools worth driving after engine changes. It begins with `corpus_prepare` on a temp directory containing a .txt file, continues with `write runs/briefs`, then `find`, and ends with `coverage`.

The `find` step is tried twice over. First, he passes citations in this shape:

```
cites: [{doc_id, lines, has}]
```

He should get one citation per cite, each with `kind:"exact"`. Second, he includes a bogus `has` value. The expected result is that this row is rejected while the batch stays intact. Both outcomes are part of the check, so he needs the valid and the bogus case.